**Q: A friend fixed her Claude agent's token problem with tool search. Should I copy what she did?**

Only if your tokens go where hers went. Claude Platform's four approaches act at different points in the pipeline, so find your source of pressure first and match it.

If definitions for 10 or more tools load upfront and most aren't needed every turn, tool search fits you too. Chains of calls that could run as a single script point to programmatic tool calling. Stable definitions repeated across many requests call for prompt caching, which lowers their cost but not their size. Long conversations full of `tool_result` blocks that no longer matter need context editing. An agent with four tools and a very long history, for instance, should look at context editing.